**My Claude iPhone widget says "Can't use Stripe." What else is blocked?**

Custom widgets in Claude for iOS (beta; Pro, Max, and Ultra) can't use:

- Claude Docs, including documents and sheets (Google Sheets works)
- Claude Data
- Most finance, health, or fitness apps, such as QuickBooks, TurboTax, Credit Karma, Stripe, and Strava
- Zapier, Square, and Amazon Selling Partner
- Connectors that start Claude Code sessions

A widget that needs one of these says so, as yours did. Finance, health, or fitness information can still reach a widget through a connector (a connected app) that you add yourself, a website, or an email.